A field-service app has its own custom tool called `navigate`, which plans driving routes. After the developer also lets Claude operate webpages, URLs start arriving at the routing function.

The collision comes from dispatching on `name` alone. With the browser use tool (`browser_toolset_20260801`) on the Claude API, a custom tool in the same request may share its name with a member, one of the toolset's browser operations such as `navigate`, `type` or `screenshot`. Browser calls are marked by `"toolset_name": "browser"` on the `tool_use` block, so the application should dispatch on the pair (`toolset_name`, `name`).

In Python SDK terms, a block where `block.toolset_name == "browser"` and `block.name == "navigate"` goes to the browser automation. A `navigate` call to the custom tool goes to the route planner. Each browser result echoes `toolset_name` when it is returned.